A developer tuning a recipe-suggestion app built on the Claude API has spent six rounds editing prompts, and her draft pull request opens with the big gain on the cases she studied each round. That is the wrong number to lead with.

She ran an eval hill-climb, the loop behind `/claude-api hillclimb`: run a fixed eval, read failures, change the codebase, run again. The cases read while iterating form the train set, and the held-out cases form the test set. The report's headline is the test score at baseline, then the test score at the winning round, each with a confidence interval, followed by the delta between them. Gains on train cases describe the process, since the changes were shaped by reading those very cases. She moves the train improvement further down as supporting detail and puts the test delta at the top.